There are two equivalent ways to switch off workflows in Claude Code. One is the `disableWorkflows` setting; the other is an environment variable, `CLAUDE_CODE_DISABLE_WORKFLOWS`, given the value `1`. In Windows PowerShell, the variable form looks like this and holds for the current terminal session:

```powershell
$env:CLAUDE_CODE_DISABLE_WORKFLOWS = "1"
claude
```